A library catalog assistant written in Python should fetch its server's tools once and then reuse that list. Tool list pinning (beta) in the MCP connector, the Messages API link to remote Model Context Protocol servers, does it in two calls. The first leaves the toolset unpinned, so the response includes an `mcp_tool_listing` block. The second copies that block's tools into the toolset:

```python
client = anthropic.Anthropic()

mcp_servers = [{
    "type": "url",
    "url": "https://example-server.modelcontextprotocol.io/sse",
    "name": "example-mcp",
    "authorization_token": "YOUR_TOKEN",
}]
messages = [{"role": "user", "content": "What tools do you have available?"}]

first = client.beta.messages.create(
    model="claude-opus-5-6",
    max_tokens=1024,
    betas=["mcp-client-2026-09-15"],
    mcp_servers=mcp_servers,
    tools=[{"type": "mcp_toolset", "mcp_server_name": "example-mcp"}],
    messages=messages,
)

listing = next(block for block in first.content if block.type == "mcp_tool_listing")

second = client.beta.messages.create(
    model="claude-opus-5-6",
    max_tokens=1024,
    betas=["mcp-client-2026-09-15"],
    mcp_servers=mcp_servers,
    tools=[{
        "type": "mcp_toolset",
        "mcp_server_name": "example-mcp",
        "tools": [
            {
                "name": tool.name,
                "description": tool.description,
                "input_schema": tool.input_schema,
            }
            for tool in listing.tools
        ],
    }],
    messages=messages,
)
```

Because the API doesn't query the server for tools on the second call, `second.content` has no listing block. The `mcp-client-2026-11-21` header supports pinning too.